**Q: Am I right that the Zoom Video SDK for Windows has separate sender classes per media type, rather than one generic sender?**

Yes, the Senders group in the partner-built Zoom plugin's Windows API reference (anthropics/knowledge-work-plugins) is split by media type and holds five classes. Three are raw data senders: `IZoomVideoSDKAudioSender` for audio, `IZoomVideoSDKVideoSender` for video and `IZoomVideoSDKShareSender` for share. The other two concern share audio. `IZoomVideoSDKShareAudioSender` is the share audio sender, and `IZoomVideoSDKShareAudioSource` is the share audio source, which sits in the Senders group even though its name ends in `Source`. Share audio therefore has its own sender, distinct from both the audio sender and the share sender.